A museum's IT developer has just edited both OAuth discovery documents for the collections MCP server and wants Claude to pick up the new addresses.

Those edits are split metadata, the Claude Enterprise method that lists an MCP tunnel hostname for Claude and another hostname for browsers. The last step depends on the server's connector and on **Tunnel OAuth configuration**, the alternative setting that stores URLs in the connector:

- With no connector yet, an Owner adds one with that setting off.
- With a connector that has the setting on, an Owner removes it and adds it again with the setting off. Members then have to connect again.
- With any other connector, wait 5 minutes, and Claude reads the metadata again at the next sign-in.

The museum's connector never used the setting, so she waits 5 minutes and then signs in.